**If I set effort to `xhigh` on Claude Opus 4.8, is thinking turned on too, or do I need something else in the request?**

You need to turn it on explicitly. On Claude Opus 4.8, thinking is off unless the request sets adaptive thinking:

```text
thinking: {type: "adaptive"}
```

A Claude API request to Claude Opus 4.8 that leaves this out runs without thinking. Once it is set, the model's triggering behavior, meaning how often it chooses to think before answering, is steerable through your prompt, so you can add guidance if it thinks more often than you would like.